# The Agent SDK Development Plugin

Anthropic's `claude-plugins-official` GitHub repository contains, in the folder `plugins/agent-sdk-dev`, a plugin called the Agent SDK Development Plugin. Its purpose is creating and verifying Claude Agent SDK applications written in Python or TypeScript. The plugin spans the whole lifecycle of such an application. It begins with scaffolding, meaning the generation of a new project's first files, and continues through verification against best practices and the patterns in the official documentation.

Three components do this work. One is a command, `/new-sdk-app`, which handles creation. The other two are verifier agents, which examine an application for correct setup and best practices, and they are divided by language: `agent-sdk-verifier-py` serves Python applications and `agent-sdk-verifier-ts` serves TypeScript applications.

The command is interactive, so it leads the developer through the creation of a new application by asking questions along the way. There are two ways to invoke it. The first supplies the project's name as an argument:

```bash
/new-sdk-app my-project-name
```

The second omits the argument:

```bash
/new-sdk-app
```

On installation, the plugin's README says that the plugin is included in the Claude Code repository. It lists a single prerequisite, which is that Claude Code be installed, and states that the plugin's commands and agents are then automatically available. By that account, a developer who already has Claude Code can start a Python or TypeScript project by running `/new-sdk-app`.